The clinical-trial-protocol-skill in Anthropic's anthropics/healthcare repository offers two modes, and both start from an intervention idea, meaning a medical device or a drug. Research Only Mode runs Steps 0-1, which collect information on the intervention and research similar protocols. Full Protocol Mode runs Steps 0-5, continuing past the research through writing the protocol sections to generating the final file.